A single deletion request that reaches all registered companies, Common Room among them, is available to individuals in California through DROP, the state's Delete Request and Opt-Out Platform. To opt out of the sale of their data, people can submit the Zoom Common Room data subject rights request form (zoom.us/dsar-form). These routes are described in the README of the Common Room plugin for Claude, which also states that applicable privacy laws give people in Common Room's enrichment database a right to request deletion.